Diego's MCP server receives a PagerDuty webhook for every incident in the company. One on-call agent cares only about a single severity, while another wants everything. His handler currently loops over subscribers by hand.

Broadcast emit, from the non-normative SDK guidance in SEP-3415 (MCP Events Extension, created 2026-10-05, status Final), is meant for upstreams that deliver all events regardless of subscription arguments. The server emits without naming a subscription, as in this Python example:

```python
async def on_pagerduty_webhook(payload):
    server.emit(Event(
        name="incident.created",
        data={"incidentId": payload["id"], "severity": payload["severity"], ...}
    ))
```

The SDK fans the event out to each active subscription for `incident.created` and calls two author-supplied hooks in order. First `match` decides whether that subscription receives the event, here by comparing `severity`. Then `transform` shapes the payload, which in the PagerDuty case means redacting fields per subscriber. Diego writes the two hooks and removes his loop.